Objects created through the Claude Managed Agents API land in the workspace of the API key that created them. The platform.claude.com Console, meanwhile, displays one workspace at a time, the one currently selected. A founder viewing a different workspace can look up the key under Settings → API Keys, change to the workspace it belongs to, and go to Managed Agents there. The launch-your-agent skill for Claude Code gives this as its answer to "I can't see it in the Console".